A biostatistician helping to draft a protocol is asked how outsiders will learn that the trial exists, see its results and eventually obtain its data. She wants wording she can adapt.

FDA-Clinical-Protocol-Template.md, the template in Anthropic's clinical-trial-protocol skill in the anthropics/healthcare repository, has customizable example text for this in section 10.1.11. It says the trial will be registered at ClinicalTrials.gov and that its results information will be submitted there, in keeping with the NIH Data Sharing Policy, the Policy on the Dissemination of NIH-Funded Clinical Trial Information and the Clinical Trials Registration and Results Information Submission rule. Every attempt will be made to publish results in peer-reviewed journals. Data may be requested "x years after the completion of the primary endpoint" by contacting "<specify person or awardee institution, or name of data repository>." She replaces the x with a number of years and names the contact.